Before a lesson plan can be drafted, Claude needs the academic standard it will align to. In the `k12-lesson-plan-creation` skill from anthropics/k12-teacher-skills, one rule covers every subject. Claude must not look the standard up through `find_curriculum_lessons`. It supplies the subject as `academicSubject` and the teacher's U.S. state as `jurisdiction`, where each is known, and sends them to the Learning Commons Knowledge Graph tool meant for the lookup, `find_standard_statement`.